**Claude for Linux (beta)**

Claude for Linux is the Linux version of the Claude desktop app, which offers Claude Code in its Code tab, and it is in beta. It targets Ubuntu and Debian. You install it with apt or from a .deb package, then open Claude from your application launcher and sign in with your Anthropic account to begin.